Computer use on Claude Opus 5.5 (`claude-opus-5-5`) was split by platform at the September 22, 2026 launch:

- Claude API: `computer_toolset_20260801` was required, and `computer_20251124` returned a 400 error.
- Claude Models on Google Cloud (Google managed): the same requirement and the same error applied.
- Amazon Bedrock: the earlier `computer_20251124` tool kept working.

Choose the tool version according to where the request is sent.